Session resource routes, under `/v1/sessions/{id}/resources`, use two IAM actions on Claude Platform on AWS, where sessions are part of Claude Managed Agents.

```text
GET    /v1/sessions/{id}/resources        GetSession
GET    /v1/sessions/{id}/resources/{id}   GetSession
POST   /v1/sessions/{id}/resources        UpdateSession
POST   /v1/sessions/{id}/resources/{id}   UpdateSession
DELETE /v1/sessions/{id}/resources/{id}   UpdateSession
```

Both reads are covered by `GetSession`, and all three writes are covered by `UpdateSession`. The `DELETE` route is among those writes, so `DeleteSession` is not the action that permits it.